How does Claude know when to call a function you wrote, and which arguments to pass? When you build a tool for the Claude API, the function is only the first step. Claude also needs something to read that explains what the function accepts and how it is meant to be used. That reading material is a JSON schema, created as the step right after writing the tool function, and it serves as Claude's documentation for deciding when and how to make a call.